Seeing a `request_uri` value in an example redirect, a developer on a beekeeping record app guesses that it should point at a page on the app's own server, and starts inventing one.

The app doesn't make that value up. In Claude Platform OAuth it comes from a pushed authorization request (PAR). The back end first sends the authorization parameters, with its client authentication, in a `POST` to `https://auth.claude.com/v1/oauth/par`. `auth.claude.com` answers with a `request_uri`, which the app uses when redirecting the browser to the approval page at `https://auth.claude.com/oauth/authorize`.

If the `request_uri` has expired or was already used, `auth.claude.com` shows an error page and doesn't redirect the browser back. The app then starts over with a new pushed authorization request. PAR is required for Linked billing.

Claude Platform OAuth is a Beta Service; it can change and might not be suitable for production use.